**Incident review: a nightly test run stopped halfway**

*System.* A Python agent uses async tools on the Claude Messages API. It answers a slow `run_tests` call with a `tool_result` whose `status` is `"running"` and sends the outcome later. The code follows the sample loop based on the tutorial "Build an async tool loop":

```python
client = anthropic.Anthropic(max_retries=10)
```

*What happened.* Requests failed for several minutes while tests were running. The client's 10 retries (the SDK's default is 2) usually take under a minute, or longer if the API says how long to wait. The last retry failed too, so the loop ended, and its `finally` block stopped the running work as designed. An error that the SDK doesn't retry ends the loop in the same way.

*Action 1: let the work outlast the retries.* The agent will catch overload and connection errors and send the request again while calls are running, with a delay between attempts and a limit on them. A reviewer objected that wrapping the SDK in a retry loop is normally advised against. That's true, and this case is an exception because the extra attempts keep running work alive.

*Action 2: contain tool errors.* The review also found a quick tool, added by the team, whose exception could end the loop. When a quick tool fails or a slow tool can't start, the application should answer that call with a `failed` result and carry on. The tutorial's programs leave this step to developers for their own tools, so each of our tools will be checked for it.